**Case studies: three teams pick a route to Claude**

*A startup with no cloud contract.* It is building its first integration and wants every feature. New integrations, full feature access and a direct relationship with Anthropic are what the first-party Claude API serves best. Its Messages requests may be as large as 128 MB.

*A retailer committed to Google Cloud.* An existing cloud commitment points to a cloud platform API, as would consolidated cloud billing or specific compliance requirements. Google Cloud has two offerings with near-identical names. Claude Models on Google Cloud (Google managed) is partner-operated and limits requests to 30 MB. Claude Models on Google Cloud (Anthropic managed) is operated by Anthropic and supports Messages and Token Counting requests up to 32 MB. The retailer plans to use Claude Managed Agents, which is available through the Anthropic managed offering, so it chooses that one.

*A logistics firm that wants a single Azure bill.* On Microsoft Azure, Claude is reached through Microsoft Foundry, which Anthropic operates. The firm's prototype sent 50 MB Messages requests to the first-party API without trouble. Foundry supports Messages and Token Counting requests up to 32 MB, so those payloads must shrink. AWS would not help: Claude Platform on AWS has the same 32 MB figure, and Amazon Bedrock stops at 20 MB.

Before committing, each cloud team confirms the size figures in its platform's documentation, where the current values are kept.